A support engineer shares an incident channel with the on-call rotation. She wants a current picture she can look up, but she dreads a bot filling the channel with "nothing new" messages.

The weather report routine in the On-Call Kit (anthropics/oncall-kit, file `templates/routines.md`) separates those two needs. Claude posts to the channel only when one of the weather skill's gates fires, a gate being an event condition inside the skill. The report itself, kept in a canvas or a repo file, is updated on every full cycle whether or not a gate fired. The routine's wording is:

```
Post
to this channel only when one of the skill's gates fires; update the
{{report canvas / repo file}} every full cycle regardless.
```

The kit's reasoning is that the channel hears only about events, and the report page absorbs everything else.